**My history array is `Anthropic.MessageParam[]`. What has to change in my TypeScript once I adopt Claude's server-side conversation summarizing?**

That feature is compaction, and because it is in beta your code moves to the SDK's beta namespace. Call `client.beta.messages.create`, pass `betas: ["compact-2026-01-12"]`, type the history as `Anthropic.Beta.BetaMessageParam[]`, and use `Anthropic.Beta.BetaTextBlock` for text blocks in the response.

```typescript
const messages: Anthropic.Beta.BetaMessageParam[] = [
  { role: "user", content: "Help me build a Python web scraper" },
];

const response = await client.beta.messages.create({
  betas: ["compact-2026-01-12"],
  model: "claude-opus-5-6",
  max_tokens: 16000,
  messages,
  context_management: { edits: [{ type: "compact_20260112" }] },
});

const textBlock = response.content.find(
  (b): b is Anthropic.Beta.BetaTextBlock => b.type === "text",
);
```

Compaction works on Fable / Mythos 5/5.1/5.2, Opus 4.6+ and Sonnet 4.6+. Append `response.content` in full to `messages`, so that any `compaction` block is sent back.